**Q: Walk me through Linked billing end to end, first click to tokens. Numbered list preferred.**

Linked billing (Claude Platform OAuth, beta) links a customer's Claude organization in this order:

1. A user at the customer's company clicks the "Link your Claude organization" button in your product, and the browser sends the click to your back end.
2. Your back end redirects the browser to Claude's approval page on `auth.claude.com`.
3. The person signs in and approves your app. This takes the Admin or Billing role in the customer's organization.
4. `auth.claude.com` redirects the browser back with a one-time code, which the browser delivers to your back end.
5. Your back end sends that code to `auth.claude.com` and receives the connection ID and OAuth tokens.